The Issuer and `AuthorityKeyIdentifier` requirements together define which certificate authority (CA) may stand behind a server certificate that you issue for an MCP tunnel in Claude Enterprise. Issuer requires a direct signature from a CA that is active on the tunnel, meaning that it has been added and is neither revoked nor expired. `AuthorityKeyIdentifier` must be present on the server certificate, with a value that matches the `SubjectKeyIdentifier` of that CA.